**What does the minutes-calculation guide in the Zoom plugin for Claude actually help with?**

It covers tracking and calculating usage minutes for two Zoom products: Video SDK sessions and Meeting SDK meetings. The stated goals are accurate billing projections, cost management and cost optimization. You'll find it as a use case inside the general skill of the Zoom plugin, under `partner-built/zoom-plugin` in the anthropics/knowledge-work-plugins GitHub repository, in the file `skills/general/use-cases/minutes-calculation.md` with the title "Minutes Calculation for Billing". The plugin as a whole is a Claude plugin for planning, building and debugging Zoom integrations, and this use case deals with working out how many billable minutes an integration consumes.